Pinning a Claude API integration to a 4.x model calls for the exact ID of that version. A team holding at Claude Haiku 4.5 sets the model to `claude-haiku-4-5`, and one holding at Claude Sonnet 4.6 sets `claude-sonnet-4-6`. In the Opus family, version 4.6 is `claude-opus-4-6`, version 4.7 is `claude-opus-4-7`, and version 4.8 is `claude-opus-4-8`. Other 4.x IDs should not be invented by following this pattern, because an incorrect model ID causes an API error.